Editing or removing just one file in a multi-file skill is done in the skill's folder, followed by a reload of Claude Desktop and a new chat. The reload command is **View > Reload**, or F5 on Windows. A Claude for Government user reaches the folder by opening the skill from **Plugins > Skills**, called **Customize > Skills** in earlier versions. The folder to open is highlighted after the user chooses the three-dot menu entry beginning with **Show in**.